**Q: Hi! My Claude Skills script makes a spreadsheet, a deck and a PDF, and I'd love one tidy list of the files at the end, with sizes. Is there an example I can copy?**

The Claude Cookbook notebook "Claude Skills for financial applications" (October 15, 2025, Anthropic Python SDK) ends its reporting pipeline that way. Each step yields a list of download results (`excel_results`, `ppt_results`, `pdf_results`), and the notebook concatenates them:

```python
import os

all_results = excel_results + ppt_results + pdf_results
for i, result in enumerate(all_results, 1):
    if result["success"]:
        print(f"{i}. {os.path.basename(result['output_path'])} ({result['size'] / 1024:.1f} KB)")
```

`os.path.basename` reduces the path to the file name, and dividing `size` by 1024 gives kilobytes. Only results whose `success` value is true are printed, so failed results are skipped silently and show up only as gaps in the numbering.